A data engineer is defining warehouse tables for Claude conversations and has sketched one text column per message. The remote session transcripts she loads come from the Compliance API for Claude Enterprise organizations, at `/v1/compliance/apps/sessions/remote/{session_id}/messages`, and their shape is richer. Each message has an `id`, a `role` of `user` or `assistant`, a `created_at`, and a `content` array of `text`, `tool_use`, and `tool_result` blocks:

```json
{
  "id": "csev_01BcDeFgHjKmNpQrStUvWxY4",
  "role": "assistant",
  "created_at": "2026-07-01T17:04:06Z",
  "content": [
    {
      "type": "text",
      "text": "I'll start by reading the spreadsheet...",
      "truncated": false
    }
  ],
  "sent_by_user_id": null,
  "content_unavailable": false
}
```

A child table of blocks suits that array. She should also store `content_unavailable`, which is `true` when a message's content cannot be returned at all, for example because it exceeds size bounds.